**Answering in chat, by case id**

A user who wants to comment on one eval input names its case id in the chat. For that to work in the `claude-api` skill's eval tooling, the user needs to see the complete text of each input with its id and tags beside it, and needs the question and these reply instructions written out where they are reading. A sample or a shortened listing does not meet the rule. The static HTML page that provides all this is the inputs review page.